**The life of a credential in Claude Managed Agents, from storage to expiry**

Follow one token through an issue-triage agent that reads tickets from an MCP server and pushes fixes to an attached GitHub repository.

*Storage.* The developer calls `client.beta.vaults.create(...)` in the SDK to make a vault, the Anthropic-managed store for credentials. An internal tool where everyone acts under the same account can use one shared vault, while an application serving separate tenants or users can create one vault for each. Credentials are added with `client.beta.vaults.credentials.create(...)`, where an MCP credential is keyed by its server URL and an environment-variable credential by `secret_name`.

*Attachment.* A session gains access to the vault when it is created with this field:

```json
{ "vault_ids": ["vlt_..."] }
```

*Use.* When the agent calls an MCP tool, the request travels through an Anthropic-side proxy, which pulls the token from the vault and adds it to the outgoing request. The token is never in the sandbox. GitHub traffic for the attached repository takes a parallel route: `git pull`, `git push` and GitHub REST calls go through a git proxy that supplies the `authorization_token` from the `github_repository` resource once the request is outside the sandbox.

*Renewal or expiry.* For an `mcp_oauth` credential, the outcome depends on its `refresh` block. With the block present, Anthropic posts the `refresh_token` grant to the block's `token_endpoint` and renews the token before it expires. A developer holding only a non-refreshable access token omits `refresh` entirely, and the agent keeps MCP access until that token expires and then loses it.